The Orange Book and the Purple Book are the two references that Anthropic's clinical-trial-protocol skill calls essential for drug and biologic research. According to the skill, part of the healthcare plugin in the anthropics/healthcare GitHub repository, the Orange Book is where the reference drug is identified for an ANDA (the generic drug pathway) or a 505(b)(2) application (a modified approved product). The Purple Book serves that role for a BLA, the pathway for biologics.